Troubleshooting structured outputs, a Claude API guide, has an entry titled "A strict tool call is missing or cut off". A strict tool is a tool defined with `strict: true`. The entry describes only models later than Claude 5.5, with one exception: its advice to run tools only when the stop reason is `tool_use`. That advice also holds on Claude Mythos Preview and on models versioned 5.5 or lower, such as Claude Haiku 5.5 and Claude Fable 5.2.